**My agent uses context editing. Is there anything to verify before I move it from Claude Opus 5 to Claude Opus 5.6?**

Yes. Check that your agent saves tool results. For Messages API code moving to Claude Opus 5.6, this check is on the migration checklist for any agent that uses context editing. Your starting model is covered, and so are Claude Opus 5.5, Opus 4.8, Opus 4.7, Opus 4.6, Opus 4.5, Opus 4.1, Claude Sonnet 5.5 and Claude Sonnet 5. Claude Sonnet 5.6 is the one starting model that isn't listed for this step. Run the check in a development environment before production traffic goes to `claude-opus-5-6`.